**Q: I'm new to using Claude Code inside VS Code. When it asks for permission to do something, can I control where my choice gets stored?**

You can, as of Claude Code 2.1.3. The changelog's VS Code entry for that release added a clickable destination selector to permission requests, and it lets you pick where the settings are saved. There are four destinations: this project, all projects, shared with team, or session only. A choice meant only for the work in front of you can go to session only, while one that your colleagues should also have can be saved as shared with team.